# Decision Guide: Does Your Claude Application Need Routing?

In a routing workflow, an application built on the Claude API categorizes each incoming request and forwards it to a specialized processing pipeline. The alternative is one prompt that handles everything. Routing addresses the case where different request types need different handling, and four questions show whether it fits.

**Do the requests differ in kind?** Routing works well when the application receives diverse types of requests that call for different approaches.

**Can you name the categories?** You need clearly defined categories that cover your use cases. Defining them is also the first step of building the workflow, because every category then receives its own specialized prompt template. A video script tool, for example, might settle on Entertainment, Educational, Comedy, Personal vlog, Reviews and Storytelling, and write a template for each one.

**Can Claude sort the requests reliably?** The workflow uses a call to Claude to assign the category, and that result decides which pipeline runs. The pattern suits applications where Claude can handle this categorization step reliably.

**Is the gain larger than the cost?** The routing step adds overhead, since the categorization call happens before the specialized processing. The performance benefit of that specialized processing has to outweigh the overhead.

Some kinds of application benefit especially from the pattern:

- Customer service bots
- Content generation tools
- Any application where the right response depends heavily on understanding what type of request is being made